`url_sources` was added to the `web_fetch` tool config for Managed Agents in version 0.132.0 of the Anthropic TypeScript SDK, released on 2026-10-07. Two days afterward, version 0.133.0 (2026-10-09) extended Managed Agents further with three additions: workflows, multiagent configuration, and filtering by thread status.